Rakuten, the Japanese technology company with over 70 businesses across e-commerce, travel, fintech, digital content and communications, first tried Claude Code in pilot implementations. Claude Code is Anthropic's AI coding tool, used through a terminal interface. Anthropic's case study on Rakuten reports that those pilots were successful and that the company's leadership then committed to scaling Claude Code access across its massive developer organization, which numbers thousands of developers serving millions of customers.